**`BrowserTripleClickConfig`, `BrowserTypeConfig` and `BrowserWaitConfig`**

`BrowserTripleClickConfig`, `BrowserTypeConfig` and `BrowserWaitConfig` are config override objects in the Claude Messages API. Each one belongs to a single member, or action, of the browser toolset. The first holds the overrides for `triple_click`, the second for `type`, and the third for `wait`. They are distinct from the input objects of the same actions, such as `BrowserWaitInput`.

```
triple_click  BrowserTripleClickConfig
type          BrowserTypeConfig
wait          BrowserWaitConfig
```